**Identifiers in Claude Tag plugin management**

Two kinds of ID appear in every plugin change made with the Claude Tag API, a beta API (header `experimental-claude-tag-2026-10-21`) offered only to Claude Enterprise organizations.

The first identifies a Bundle and starts with `capp_`. A Claude Tag Bundle equips Claude with tools in the Slack workspaces and channels where it is attached, and it can load plugins that bring skills, hooks, and MCP servers into Claude's sessions.

The second identifies a plugin and starts with `plugin_`. Both kinds appear together in the object returned when you read or update a Bundle's plugins: `type` is `"bundle_plugins"`, `bundle_id` holds the Bundle's ID, and `plugin_ids` is an array of plugin IDs. Presence in that array doesn't prove that a plugin loads, since deleted plugins and other non-loading entries can remain.

How you discover a plugin's ID depends on its publisher.

**Published by your organization.** List plugins with the Plugins API using the filter `owner_type=organization`. The `id` of each plugin is the value to use.

**Published by Anthropic.** These plugins are absent from the Plugins API's list, so the ID is found by comparison. Pick a Bundle that should run the plugin and read its plugins. Add the plugin to that Bundle in claude.ai, then read the plugins a second time. The ID that is new in the second read belongs to the plugin, and it works with other Bundles as well.

A correct ID doesn't guarantee acceptance. The Claude Tag API refuses to add any plugin that doesn't meet its conditions for adding plugins.